No separate package is needed to call Claude Managed Agents on Amazon Bedrock, which is in beta. The packages for Claude in Amazon Bedrock already contain the client, so a new project installs the latest version and an existing project upgrades. Developers who work without an SDK call the REST API, using the reference linked from [AWS's guide to Claude Managed Agents](https://docs.aws.amazon.com/bedrock/latest/userguide/claude-managed-agents-bedrock.html).